Two retired teachers disagree about what kind of outing to plan. One wants gentle strolls close to home, and the other keeps a list of big trips she hopes to make someday. They ask whether a single trail service, reachable from Claude, could suit them both.

According to its listing in the Claude marketplace, AllTrails covers that range. The listing says, "From local walks to bucket-list adventures, AllTrails helps you discover new places and connect with the outdoors." A local walk matches the first teacher's wish, and a bucket-list adventure, meaning a trip someone hopes to take in their lifetime, matches the second. AllTrails is an outdoor exploration platform, and its plugin lets people find their next outdoor adventure directly in Claude. Either teacher can start from the "Add to Claude" link on the AllTrails marketplace page.